**"Already linked elsewhere" at a marina software company**

While connecting an AWS account in Anthropic's Verification Portal, the admin of a marina berth-management product learns that the account is tied to a different Anthropic organization. He searches the settings for a way to detach it and finds none.

You can't unlink an AWS account yourself, which is why the choice of organization matters when setting up zero data retention (ZDR) for end customers on Amazon Bedrock. The correct one is the organization on the Claude API that holds your user profiles, whose IDs you send on end customers' requests.

His next move depends on where those profiles are. If the organization already linked to the account holds them, he requests access in AWS again and signs in to that organization when the portal opens. If it doesn't hold them, he contacts the Anthropic account team.